**Q: So once I supply the drawings, the claude-for-legal infringement-triage skill will tell me whether the knockoff infringes our design patent, correct?**

No. In Anthropic's ip-legal plugin, `infringement-triage` "flags issues; it does not assess infringement." Its design patent output walks through the features and marks which look functional, and therefore unprotected, and which look ornamental. It raises a damages flag under 35 U.S.C. §289, where damages are the infringer's total profits on the "article of manufacture," and it does not compute that amount. A trade dress cross-flag is added too, since the same ornamental-shape facts usually raise a parallel Lanham Act §43(a) question. Anything beyond first-pass triage is routed to a design patent specialist, because design patent litigation is a subspecialty.